**Q: I've used `EnvironmentWorker` before and it handled the lifecycle for me. Why doesn't the claude-quickstarts Cloudflare Worker demo just use it?**

It can't run there. `EnvironmentWorker` pulls in `agent-toolset/node`, a Node-only module that a Cloudflare Workers isolate cannot run. The Cloudflare Worker self-hosted sandbox demo in anthropics/claude-quickstarts uses the lower-level `SessionToolRunner` instead and serves as the library-usage reference for it. At that level you pass in your own tools, and your own code owns two duties for the work item claimed from the environment's queue: sending its heartbeat and force-stopping it. `EnvironmentWorker` composes all of that for you, so the demo shows what you write yourself when that class is not an option.